**Image Enhancer: a plugin in the Claude marketplace**

Image Enhancer is a photo-restoration plugin listed in the Claude marketplace. It works on pictures held in the user's MegaScenes library and addresses three kinds of problem photo: blurry ones, noisy ones and old ones. The plugin sharpens and restores such a picture. According to its marketplace listing, the result has "cleaner detail, less grain and restored faces, at a higher resolution."

Two components make up the plugin, and they do different jobs.

The first is a connector called Megascenes Image Enhancer. Its role is the link to the outside service: it connects to megascenes.com.

The second is a skill named `image-enhancer`. The skill comes with a description of when it should be used, which is whenever a person asks for a blurry, noisy or old photo to be enhanced, unblurred, restored or sharpened. The same description states what the person gets back. The skill delivers the photo as a finished file, produced with Image Enhancer by MegaScenes.

The names involved are similar but refer to separate things. "Image Enhancer" is the plugin's title in the Claude marketplace, "Megascenes Image Enhancer" is the connector inside it, and `image-enhancer`, in lowercase with a hyphen, is the skill. "Image Enhancer by MegaScenes" is what the skill's description names as the means of delivering the finished file.